`/goal` is the Claude Code command for defining what done looks like in a goal-based loop. Run with no arguments, it shows the number of turns and the token usage so far. The June 30, 2026 article "Loop engineering: Getting started with loops" lists this bare form among the ways to review what a loop is using.

```
/goal
```